An evaluation harness at a sports-statistics company runs the same match reports through several generations of Claude Opus. Scoring is automatic, so every model in the comparison has to answer in an identical JSON shape, and the analyst needs to know which Opus versions can be included.

Structured outputs provide the fixed shape by making Claude's response follow a JSON schema sent with the request. Seven Opus models support the feature:

- `claude-opus-5-6`
- `claude-opus-5-5`
- `claude-opus-5`
- `claude-opus-4-8`
- `claude-opus-4-7`
- `claude-opus-4-6`
- `claude-opus-4-5-20251101`

The last ID carries a date suffix and should be copied in full. In the Anthropic Python SDK, the harness can keep one Pydantic class as `output_format` in `client.messages.parse`, change the `model` argument for each run, and collect `response.parsed_output`.